The founder of a three-person startup pays the company's API bill from a tight budget. He lets Claude Code work inside Anthropic's single agent loop kit, which scores an agent system on the same eval before and after each change, and he worries about finding a large evaluation run already charged.

The kit's CLAUDE.md addresses this. Anything in the kit that calls a real model spends money, so Claude is instructed to do two things before starting such a run: state how big the run is, and get a yes from the person. The wording is "Say how big the run is and get a yes first."

In practice, the founder should be told the size of the proposed run and asked to approve it. Without his yes, the instruction is that the paid run does not start.